**Why the noon reminder showed up the next morning**

Lena, a lab technician, asked Claude in a Cowork task to remind her at noon to reorder pipette tips. She quit the app before lunch, and nothing reached her that day. The next morning, when she started Claude Desktop, the reminder was there.

Her institute deploys Claude Desktop with its own model provider, which is the setup in which reminders in Cowork tasks are available. A reminder in a task on her computer comes only while Claude Desktop is open. One that falls due while the app is closed comes after she opens the app again. For a reminder that has to arrive on time, Lena leaves Claude Desktop open until it is due.